**Code review: a PDF summarizer written with the Claude Java SDK**

A developer submitted a service that summarizes PDFs under a long, fixed set of instructions and wanted those instructions cached. The draft passed them like this:

```java
.system(longSystemPrompt)
```

The reviewer's first comment was that this overload takes a bare string and cannot carry cache control. The fix is `.systemOfTextBlockParams(...)`, which accepts `TextBlockParam` items, each able to hold a `CacheControlEphemeral` marker.

The second comment confirmed the document handling. A PDF is described by a `DocumentBlockParam`, whose `.source(...)` takes either a `Base64PdfSource` for encoded bytes or a `UrlPdfSource` for a link, as in `UrlPdfSource.builder().url("https://...").build()`. Setting `.title(...)` is optional. The finished block goes inside `ContentBlockParam.ofDocument(doc)` and travels alongside a text block through `.addUserMessageOfContentBlockParams(...)`.

The revised request read:

```java
DocumentBlockParam doc = DocumentBlockParam.builder()
    .source(Base64PdfSource.builder().data(base64String).build())
    .title("My Document")
    .build();

MessageCreateParams params = MessageCreateParams.builder()
    .model("claude-opus-5-6")
    .maxTokens(16000L)
    .systemOfTextBlockParams(List.of(
        TextBlockParam.builder()
            .text(longSystemPrompt)
            .cacheControl(CacheControlEphemeral.builder().build())
            .build()))
    .addUserMessageOfContentBlockParams(List.of(
        ContentBlockParam.ofDocument(doc),
        ContentBlockParam.ofText(TextBlockParam.builder().text("Summarize this").build())))
    .build();
```

Before approving, the reviewer asked for evidence that the cache was being hit. The developer added logging of `response.usage().cacheCreationInputTokens()` and `response.usage().cacheReadInputTokens()`, the two usage values that the Java SDK provides for that check.